**Design note: a permission report for one Claude Enterprise role**

**Goal.** A Python job prints the current name and the permissions of a custom role in our Claude Enterprise organization, using the Admin API. Its input is a role ID.

**Step one: the role record.** `GET /v1/organizations/rbac_roles/{rbac_role_id}` returns the one role with that ID and supplies the report heading.

**Step two: the permission rows.** `GET /v1/organizations/rbac_roles/{rbac_role_id}/permissions` returns objects of type `rbac_role_permission`.

```python
client = anthropic.Anthropic()
role_id = "rbac_role_01CdEfGhIjKlMnOpQrStUv"

role = client.beta.organization.rbac_roles.retrieve(role_id)
print(f"display_name: {role.display_name}")

permissions = client.beta.organization.rbac_roles.permissions.list(role_id, limit=20)
for permission in permissions:
    print(permission.action)
```

**Data model.** The sketch prints actions only, but the finished report keeps each `action` beside its `resource`, because an action describes what is granted on a particular resource. The action `use`, for instance, tells a reader little until it is paired with a `connector_tool` resource and that resource's `connector_id` and `tool_name`. The report needs a layout for five kinds of resource:

- the organization's product features
- a connector tool
- a connector OAuth scope
- one connector
- every connector

**Paging rule.** Any code that handles pages itself must not stop because a page holds fewer than 20 rows. Rows for features our organization does not have enabled are omitted from the response, so a page can fall short of `limit` while `has_more` remains `true`. The same omission means the report shows no rows for features that are not enabled for us.